Chloe founded a consultancy and set up its Claude Console account with her work email last year. Now she is starting a second company. Each time she goes through sign-up with that same address, she lands back in the consultancy's account.

This is expected behavior. A single email address can create only one Claude Console organization, and signing up again routes the person back to the organization they already created. To create a new organization, Chloe needs a work email address that isn't already registered with Anthropic, such as one from her second company.

The limit covers creating organizations, not belonging to them. Her original address can still be invited to other organizations, and she can switch between them on that same email.